Before every run, a developer's script measures the monitor size on each machine at an embroidery shop, because she assumes Claude must be told the screen's width and height before it can drive the stitch-design program. She is also hunting for the right beta flag.

Neither goes into the request under the current form of computer use, the client-side tool for screenshots, mouse and keyboard. That form is the computer toolset. It is generally available, needs no beta header, and is declared in one short entry, for example with Claude Sonnet 5.6 in Python:

```python
tools=[{"type": "computer_toolset_20260801"}]
```

The entry carries no `name`. The fields `display_width_px` and `display_height_px` belong to the earlier `computer_20251124` tool and are not part of the toolset. Coordinates refer to the pixel space of the full screenshots her application returns.